# The registry-browser skill in the Legal Builder Hub plugin

The Legal Builder Hub plugin (`legal-builder-hub`, in Anthropic's GitHub repository anthropics/claude-for-legal) helps users discover and install community legal skills. A skill is defined by a `SKILL.md` file, and a registry is a collection of skills that the plugin can watch. The plugin's registry-browser skill handles discovery: it searches the watched registries for community legal skills, shows the matches with their descriptions, and offers to show the full `SKILL.md` before install.

A user invokes it as `/legal-builder-hub:registry-browser`, with an optional search query as the argument. It is also meant to be used when the user says "browse", "search skills", "find a skill for" or "what's out there for", or wants to add a new registry to the watchlist.

The skill states its purpose in three words: "Search, preview, decide." Its workflow has five steps:

1. Fetch the registry indexes.
2. Search.
3. Present the matches.
4. Preview the full `SKILL.md`.
5. Add a registry.

Three limits define the scope of registry-browser. It installs nothing, because installation belongs to the separate skill-installer skill. It gives no ratings or reviews; it shows the `SKILL.md`, and the user judges. Its search covers only the watched registries and does not extend to the whole internet.